A PHP developer uploading files for Claude no longer has to opt in to a beta. Older code sent the `files-api-2025-04-14` beta header to reach the Files API, and that code can be moved off it now that the feature has left beta. With Anthropic PHP SDK 0.43.0 or later, the current route is the client's `$client->files` property, called without any beta header.